While auditing her company's Rust service, a platform engineer finds a vulnerability. It sits in a package written by someone else, one that Anthropic's Rust client for the Claude API depends on. She is unsure whether to tell Anthropic or the package's authors.

The security policy of the Anthropic SDK for Rust settles this through its scope. The policy applies to the code in the anthropics/anthropic-sdk-rust repository. Vulnerabilities in third-party dependencies, it says, should be reported to the upstream maintainer, meaning whoever maintains that dependency. The engineer's report therefore goes to the package's maintainer. Anthropic adds that it appreciates a heads-up if the reporter believes the vulnerability affects this project, so she can also let Anthropic know if she thinks the SDK is exposed. Had the flaw been in the repository's own code, the policy would have covered it directly.